**Q: When my Zoom Phone project spills into tokens, webhooks or Contact Center, where does the phone skill send me?**

The `build-zoom-phone-integration` skill chains to four other skills inside the partner-built Zoom plugin in Anthropic's knowledge-work-plugins repository. OAuth setup and the token lifecycle go to the oauth skill (`../oauth/SKILL.md`). Phone and account resources via REST go to the rest-api skill (`../rest-api/SKILL.md`). Event delivery and signature validation belong to the webhooks skill (`../webhooks/SKILL.md`). When the user mixes Zoom Phone and Contact Center, the phone skill's routing guardrail says to chain with the contact-center skill (`../contact-center/SKILL.md`), which its chaining list labels "Contact Center blended journey".